# Code review: a Claude Code `managed-settings.json` for a Bedrock fleet

The change under review restricts managed laptops to one API provider. The author notes that the organization also enables the Mantle endpoint and sends Claude Code traffic through an LLM gateway, a service that handles authentication and routing between Claude Code and the cloud provider.

```json
{
  "allowedProviders": ["bedrock"]
}
```

**Comment 1 (blocking): Mantle is missing.** As written, the file permits Amazon Bedrock alone. Because Mantle is enabled too, it has to be listed:

```json
{
  "allowedProviders": ["bedrock", "mantle"]
}
```

Certain endpoints also need an endpoint variable in a managed `env` block, so please check whether yours do.

**Comment 2: confirm versions.** `allowedProviders` belongs in endpoint-managed settings and needs Claude Code v2.1.285 or later. Verify that the fleet meets that minimum.

**Comment 3: Cowork is affected.** With Desktop signed in to claude.ai, a Cowork session running directly on someone's machine counts as `"anthropic"`. Since this list omits that value, such sessions will be refused, whether the list ships as a file or as an MDM policy. Adding `"anthropic"` admits them, and it also admits sessions sent straight to Anthropic. Please record which outcome you intend.

**Comment 4: providers are not permissions.** This key governs which API providers the machine may use. Controlling what Claude Code is allowed to do is a separate job, handled with permission rules in managed settings.

**Comment 5 (conditional): telemetry.** If the organization uses customer-managed encryption keys (CMEK), note that CMEK doesn't apply to Claude Code's operational telemetry on sessions routed through an LLM gateway or a custom `ANTHROPIC_BASE_URL`. Delivering `DISABLE_TELEMETRY` through managed settings turns telemetry off for every developer.